# `service_key_revoked` (Claude Compliance API activity type)

`service_key_revoked` is logged when an org service key is revoked. `GET /v1/compliance/activities` in Anthropic's Compliance API returns it as a `ServiceKeyRevoked` object with two required strings: `service_key_id`, the tagged ID of the revoked key, and `service_name`. An `actor` is also included. Unlike `service_key_created`, which is logged when a key is made, this activity has no `key_name` or `scopes` field.